**Does a Claude Pro subscription work with Claude Code?**

*A friend told me a Pro plan isn't enough for Claude Code and that I'd have to buy Max first. True?*

That advice is out of date. Claude Code 1.0.11, released on June 4, 2025, made Claude Code usable with a Claude Pro subscription as well, so Pro became a valid way in from that version.

If you start on Pro and later decide you want a Claude Max plan, the same 1.0.11 release added a slash command for it. `/upgrade` was introduced to make switching to Claude Max plans smoother, and you type it at the Claude Code prompt:

```
/upgrade
```